Plugins that a person has enabled on their claude.ai account can also be useful to work that runs on a schedule. With Claude Code 2.1.314 (October 30, 2026), those account plugins started being loaded whenever such a run happened in Anthropic's cloud. The feature that received this improvement is scheduled tasks, part of Claude Code's cloud sessions.